**Q: If I accidentally pick a key name that's already taken, Azure will just reject it, won't it?**

Don't rely on a rejection. When you run `az keyvault key create` with a `--name` that matches an existing key in the Azure Key Vault, a new version is added to that existing key. You don't get the separate key you intended.

For a Claude customer-managed encryption key (CMEK), choose a name that no other key in the vault uses, and look at the vault's **Keys** list before running the command. A collision matters most when the name belongs to an RSA key already used for CMEK, since you shouldn't add an AES version to such a key.